**Can't share a chat from one of our projects, and I never used a connector in that chat. Why's it blocked?**

One likely cause is an organization setting. On Claude Team and Enterprise plans, an organization can turn off "Share chats that use connectors." With it off, users can't share chats that use connectors (Claude's links to outside apps and services) or chats that use synced content.

The restriction includes every chat in a project that has synced content. So if your project contains synced content, your chat is covered even though you didn't call a connector in it. Ask whoever manages your organization's Claude settings whether that option is off.